# How to get the complete message from a PHP stream

A streamed Claude API response reaches the Claude PHP SDK in fragments, but code often needs the finished message, for example to read token usage. The class `Anthropic\Lib\Streaming\MessageAccumulator` collects the events and produces it, including the stop reason, the usage figures and tool input already parsed.

1. Open the stream with `$client->messages->createStream()`. Named parameters need SDK v0.5.0 or later.
2. Create an accumulator with `MessageAccumulator::forMessages()`.
3. Pass every event to `accumulate()` inside the `foreach` loop.
4. Ask `isComplete()` whether the stream finished, and stop if it did not.
5. Call `message()` and read the fields you need.

```php
use Anthropic\Lib\Streaming\MessageAccumulator;

$stream = $client->messages->createStream(
    model: 'claude-opus-5-6',
    maxTokens: 64000,
    messages: [['role' => 'user', 'content' => 'Write a haiku']],
);

$accumulator = MessageAccumulator::forMessages();
foreach ($stream as $event) {
    $accumulator->accumulate($event);
}
if (!$accumulator->isComplete()) {
    throw new RuntimeException('The stream ended early');
}

$message = $accumulator->message();
echo $message->usage->outputTokens, "\n";
```

Step 4 guards against a stream that was cut short. A false result from `isComplete()` means the stream ended early, so the exception is thrown before `message()` is reached.

Step 2 depends on where the stream came from. The factory `forMessages()` belongs with `$client->messages`. Had the stream been opened on `$client->beta->messages`, the accumulator would come from `MessageAccumulator::forBetaMessages()`.